**`/claude-api prompt-audit` and structured outputs**

`/claude-api prompt-audit`, part of the `/claude-api` skill in Claude Code, was improved in version 2.1.359 on January 5, 2027. It began to find two sources of structured output problems on Opus 5.6 and Sonnet 5.6: schemas that cause such problems, and missing retries.

```
/claude-api prompt-audit
```